# Worked example: tracing a repeated sign-out in Claude for Intune

Priya administers Microsoft Intune for a company on the Enterprise plan. An employee reports that Claude for Intune, the managed version of Claude for iOS, drops back to its sign-in screen with "Couldn't sign in with Microsoft. Something went wrong."

**Is it a one-off?** Priya asks him to try again on a stable connection. The message returns on every attempt, which places the fix in the company's Intune or Entra setup.

**Does the network matter?** It fails at home too. Had it failed only on the company network or VPN, she would have checked that the network allows Microsoft Intune's endpoints and doesn't inspect their TLS traffic.

**What do the logs show?** In the Microsoft Entra admin center she opens "Sign-in logs," then "User sign-ins (non-interactive)," and filters by the application "Claude for Intune (Public)." One entry for the resource "Microsoft Mobile Application Management" failed, which indicates admin consent or a Conditional Access policy. A log with only successful entries would have sent her to the app-protection policy.

**The fix.** Admin consent, the tenant admin's approval that every organization needs and the less common of the two causes, was never granted. An Entra admin grants it, and the employee deletes Claude for Intune, reinstalls it and signs in again. Priya also reviews the app-protection policy, because fixing one cause can expose the other.

**If it had persisted.** She would contact Anthropic support with the employee's email address, the time of the attempt with its time zone, and the app version. Support may name the cause by Intune error code: 203 (consent), 225 (no policy) or 200 (no license).